**When a device loses access to an SSH host with preinstalled programs**

A user may find that Claude Desktop neither connects to an SSH host nor gets back to work still running on it. Where the host's programs were preinstalled by an administrator, one cause is a version mismatch: the host is missing a copy that this device's Claude Desktop release will accept. The requirement covers two programs, so check that an accepted version exists for the remote server and for Claude Code.